**Briefing: Netflix's maturity model for Claude Code**

The Code with Claude session "The AI-native engineer: How Netflix moves engineers up the Claude Code maturity ladder" concerns how Netflix approaches the use of Claude Code among its engineers. Its published description makes one claim about scale, one claim about method, and a promise about what the talk would contain.

*Scale.* According to the description, Netflix scales Claude Code across 3,000+ developers.

*Method.* Netflix is said to do this with a maturity model, which the session's title calls a ladder that engineers move up. The model draws a line between two conditions, worded as "uses AI" and "productively changes how software gets built." Under that distinction, a developer using AI does not by that fact alone meet the second description.

*Speaker.* Eric Wendelin was the named presenter.

*Planned content.* The billing said that Wendelin would walk attendees through three subjects:

1. the proficiencies and skills in the maturity model;
2. the infrastructure for measuring those proficiencies and skills;
3. what Netflix learned along the way.

The first two subjects are linked: one names what engineers are expected to be able to do, and the other covers how it is measured. The figure of 3,000+ developers and the wording of the two conditions both come from the session's own description.